**Q: We're rolling Claude Enterprise out to about 8,000 people. Do I have to set up each person's access one by one?**

No. Claude Enterprise has you configure groups, and a group is a named set of members. You set capabilities for the whole group at once, which is what makes an organization of hundreds or tens of thousands of members manageable. Your identity provider (IdP) already sorts people into groups, and Claude reads them automatically from the SCIM sync, so in most cases you don't rebuild them. If your organization doesn't sync, an administrator creates the groups by hand in Organization settings instead.